**Q: Query mapping calls for a trained scANVI reference? And can I skip training on the query?**

The scvi-tools skill's label transfer workflow, in the bio-research plugin of Anthropic's knowledge-work-plugins repository, uses two calls. `prepare_query_anndata` readies the unannotated query data (`adata_query`) for mapping against the reference model (`scanvi_ref`), and `load_query_data` creates a query model from that reference. You can skip the fine-tuning step that follows, but the skill describes it as "optional but recommended". It runs with `max_epochs=100` and a weight decay of 0.0.

```python
scvi.model.SCANVI.prepare_query_anndata(adata_query, scanvi_ref)

scanvi_query = scvi.model.SCANVI.load_query_data(
    adata_query,
    scanvi_ref
)

scanvi_query.train(
    max_epochs=100,
    plan_kwargs={"weight_decay": 0.0}
)
```